**Cleaning up when a failed profile revocation is retried days later**

Suppose a revocation for a whole user profile got `503` from Claude Platform OAuth (beta) and nobody retried it for three days. Repeating it with `user_profile_id` now ends the connections that are still active. It misses the leftovers of connections ended by the failed attempt, OAuth tokens for example, because that retry needed to happen within a day. What revokes them is one request per stored `ocon_` ID, using the parameter that can be retried at any time: `connection_id`.